**Q: I've written plenty of video pipelines. With the Zoom Windows Meeting SDK, I assume it's fine to encode to H.264 and upload each frame directly in the frame callback?**

It is not. The Zoom plugin's raw video capture guide, in Anthropic's knowledge-work-plugins repository, quotes official documentation on this point: "Do not perform heavy operations from within the raw data callbacks. This may cause delayed or lost data." The callback in question is `onRawDataFrameReceived`, which receives each raw video frame. The guide's sample marks both of your planned steps as things to keep out of it, since encoding blocks the callback and saving to the network is too slow:

```cpp
// DON'T: Heavy processing here
// EncodeH264(data);  // Blocks callback!
// SaveToNetwork(data);  // Too slow!
```

Copy the frame to a queue instead and let a separate thread process it.